**ap-processor and the owner's cash floor**

The ap-processor skill in Anthropic's Small Business plugin has a rule for a proposed payment run that would take the balance below the owner's stated floor, the minimum balance the owner has named. Claude is told to point this out before asking for approval and to offer a trimmed version of the run. It must not simply present a smaller run with no account of what was held back, because, in the skill's words, "the owner needs to know a vendor is waiting."